**Readiness check downloads for Claude Desktop**

The Claude Desktop readiness check, which tests whether a device can run Claude's virtual machine, comes as five separate downloads: macOS (universal), Windows arm64, Windows x64, Linux arm64 and Linux x64. The Windows x64 build, for example, is served from this URL:

```
https://claude.ai/api/desktop/win32/x64/cowork-readiness-check/latest/redirect
```

Opening the downloaded program runs the check. A device that passes reports **This computer is ready for Claude's workspace**. On Linux, where Claude Desktop is in beta, the file is run from a terminal and a ready device prints `Result: SUPPORTED`.